`labels`, the list that accompanies a `found` answer in the `sensitivity_labels.type` field of an Inference hooks file frame (Claude Enterprise, beta file checks), reports the Microsoft Purview labels Anthropic found in an upload. It may come back with entries missing or with no entries at all. A failed comparison against blocked labels is therefore no proof that the file is free of the organization's labels. For an empty list, the AI security server should fall back on whatever policy it uses for unlabeled files.